**Q: My Claude Code plugin seems fine when I try it by hand. Why would I bother with evals?**

Trying it by hand leaves three questions open, and `claude plugin eval` answers them. First, how reliably does the plugin lead Claude to the right outcome? Second, did something regress after you edited the plugin or after a new model was released? Third, how much does the plugin add compared with having no plugin at all? Plugin evals are aimed at people in your position, meaning plugin and skill authors who already have something working and want to test how it behaves. They also suit teams that gate plugin changes in CI on the resulting score.